The compaction trigger is the input-token level at which the Claude API's compaction feature acts, and its default is 150K. Once a conversation's input tokens reach that level, earlier context is summarized automatically, on the server. Compaction is in beta and is meant for long conversations. Supported models are Fable / Mythos 5/5.1/5.2, Opus 4.6+ and Sonnet 4.6+. The API returns a `compaction` block, which must be passed back on later requests.